**`webinar.rtms_started`**

`webinar.rtms_started` is the Zoom webhook event sent when an RTMS stream is ready for a webinar. The Zoom plugin's RTMS webhooks reference flags one point as important: webinar payloads use `meeting_uuid`, not `webinar_uuid`. It adds that the signature and the connection flow are identical to those for meetings.

```json
{
  "event": "webinar.rtms_started",
  "payload": {
    "account_id": "account_id",
    "object": {
      "meeting_id": "meeting_id",
      "meeting_uuid": "meeting_uuid",
      "host_id": "host_user_id",
      "rtms_stream_id": "stream_id",
      "server_urls": "wss://rtms-sjc1.zoom.us/...",
      "signature": "auth_signature"
    }
  }
}
```